**`CLAUDE_CODE_USE_BEDROCK` with a gateway**

`CLAUDE_CODE_USE_BEDROCK` is one of three variables that route Claude Code to Amazon Bedrock through an LLM gateway, the proxy an organization runs in front of the model provider. `ANTHROPIC_BEDROCK_BASE_URL` gives the gateway address in place of `ANTHROPIC_BASE_URL`, and `CLAUDE_CODE_SKIP_BEDROCK_AUTH` stops Claude Code from signing requests with the cloud provider's credentials. Use this block only if your gateway team named Bedrock. For Bash or Zsh:

```bash
export ANTHROPIC_BEDROCK_BASE_URL=https://llm-gateway.example.com/bedrock
export CLAUDE_CODE_SKIP_BEDROCK_AUTH=1
export CLAUDE_CODE_USE_BEDROCK=1
```

PowerShell takes the same values in the `$env:NAME = "value"` form.